**Q: My Claude API harness breaks preserved thinking in five different ways. Do I start with the most frequent pattern?**

Rank by turns of reasoning lost instead of raw frequency. On models with preserved thinking, such as Claude Fable 5.1, editing earlier conversation content invalidates the `thinking` blocks after the edit. A replay probe resends test conversations and records which blocks get dropped. Its per-conversation summary gives two values: the pattern in the diagnosis of the first break, and `distinct_dropped_blocks`.

Group the conversations by that first-break pattern, then add up `distinct_dropped_blocks` within each group. The resulting total is the score for that cause. Work from the highest total downward, so the cause costing the most reasoning is fixed first.